**Q: What counts as a "financial issue" in TRES Finance, and how do I pull the list?**

Financial issues are problems that TRES Finance detects during cost basis calculation, such as negative balances, missing fiat values and circular transfers. The tres-cost-basis skill in the TRES Finance plugin for Claude Code retrieves them with the `financialIssue` GraphQL query, which accepts `limit`, `offset` and `severity`. It returns `totalCount` and a list of results whose fields include `type`, `severity`, `message`, `balanceImpact`, `assetClass`, `internalAccount`, `tx` and `subTx`:

```graphql
query FinancialIssues($limit: Int, $offset: Int, $severity: String) {
  financialIssue(limit: $limit, offset: $offset, severity: $severity) {
    totalCount
    results {
      id
      type
      severity
      message
      balanceImpact
      assetClass { id symbol name }
      internalAccount { name }
      tx { identifier timestamp }
      subTx { id amount }
    }
  }
}
```